**Q: If Claude's list of my saved portfolios comes back empty for a client, that only means I haven't saved anything for them yet, correct?**

Correct. The portfolio analytics used by the `/pre-meeting` skill in Anthropic's Claude for Financial Advisors plugin read a saved portfolio, so Claude is told to list your saved portfolios and saved households before creating anything. Both lists contain saved objects only, and accounts synced from the custodian never appear in them. An empty result therefore means nothing has been saved for the household, not that the household is unknown. Claude is also to keep the two kinds distinct when reporting them: a portfolio with "Household" in its name is still a portfolio.